**Q: Plugin loads fine in Claude Code on my machine. Enough testing before I submit to the Claude plugin directory?**

Only for loading, and only if Claude Code is the sole place your users will run it. Before submitting, load the plugin on each surface your users will use, meaning every place where they will work with it, and test how it loads on each one.

Don't count on the directory's automated checks to replace this step. Validation in the developer portal and the scan that follows submission check how the plugin is built, not whether it helps the people who install it. Loading is one of two behavior tests to run beforehand. The other is running the plugin's skills on real prompts and comparing the output with what Claude produces without the plugin.